**Troubleshooting Claude Cowork customization**

**My standing rules don't seem to affect Cowork tasks.**
Check which field holds them. Open Settings and search for "instructions". Instructions for Claude are the rules that apply to every task you run, but if a separate field named Global instructions is also listed, that is the one to use for Cowork tasks.

**A rule works in one Project and nowhere else.**
It is probably written as a Project instruction. Those apply only inside their own Project, layered on top of your Instructions for Claude. Look on the Project's page under Instructions, and move the rule to your Settings-level instructions if you want it in every task.

**Claude follows a convention that I never wrote.**
On Team and Enterprise plans, an owner of the organization can set Organization instructions. This org-wide guidance reaches your conversations, tasks and Code, and it applies alongside your own instructions. Ask an owner whether the convention comes from there.

**Claude isn't using one of my tools.**
A connector is what plugs Claude into a tool, and each tool needs its own. Confirm that you have added a connector for that tool and authorized it. A single authorization is enough, after which the tool is available to Claude in any conversation.

**My tracker shows old numbers.**
Dashboards, trackers and comparison views are artifacts, which stay in the sidebar between sessions. Open the artifact and ask Claude to refresh it with current data from your connectors. You can do this at any time.